**Grouping plugins by where they live and how they are classified**

A report that groups Claude Enterprise plugins by location needs the ID of the marketplace holding each one, whether that is an organization marketplace or a member's personal one. The Plugins API supplies it as `marketplace_id`, which begins with `marketplace_`. A second column can sort plugins into `remote`, `privileged`, and `contained`, with room left for `null`. That classification reflects the version members are served, and it comes from the `reach` field.